**Q: To shorten the outage, can I deploy the old server chart and old sandbox charts in parallel? This is self-hosted Claude Managed Agents on Kubernetes, with three environments.**

No, run them in sequence. From the top directory of the old release's archive, deploy the server chart:

```bash
helm upgrade cma-server kubernetes/server/chart --namespace cma-server -f cma-server-values.yaml --wait
```

With autoscaling, this command doesn't start servers that you stopped, so they need separate steps to start. Once Helm succeeds, deploy the sandbox chart three times, substituting each environment's Helm release name, namespace and sandbox values file:

```bash
helm upgrade cma kubernetes/chart --namespace cma -f cma-values.yaml --wait
```